A team that wants to host the sandbox for Claude Managed Agents itself can do so, and the feature is called self-hosted sandboxes. Two identifiers mark this setup. One is `ANTHROPIC_ENVIRONMENT_KEY`, which is part of getting such a sandbox configured. The other is the value `self_hosted`, given as the `type` inside `config`, so the setting reads `config:{type:self_hosted}` in compact form.